The `checkJacksonVersionCompatibility` option controls the runtime version check that the Anthropic Java SDK performs on Jackson, its JSON serialization library. That check throws an exception when it detects an incompatible version. A developer who got the exception, yet is certain the version is compatible, can disable the check with this option on `AnthropicOkHttpClient` or `AnthropicOkHttpClientAsync`. With the check disabled, there is no guarantee that the SDK works correctly.